**`plugins().installation_settings()` (Anthropic Rust SDK, beta)**

`client.beta().organization().plugins().installation_settings()` manages an organization plugin's installation settings with three beta methods in the Anthropic Rust SDK. `update(InstallationSettingUpdateParams)` sends `POST /v1/organizations/plugins/{plugin_id}/installation_settings/{target}` and returns `BetaPluginInstallationSetting`. `remove(InstallationSettingRemoveParams)` sends `DELETE` to that same path and returns `BetaDeletedPluginInstallationSetting`. `list(InstallationSettingListParams)` sends `GET /v1/organizations/plugins/{plugin_id}/installation_settings` and returns `Page<BetaPluginInstallationSetting>`.

```rust
// params: InstallationSettingUpdateParams; returns BetaPluginInstallationSetting
client.beta().organization().plugins().installation_settings().update(params).await
```